# `domain_already_exists` (HTTP 409)

`domain_already_exists` is the HTTP 409 error code of Create Bundle Domain, the beta Claude API endpoint that adds a network rule, called a Bundle Domain, to a Claude Tag Bundle. It means that another Bundle Domain of the same Bundle has the same `match` and `action`. The code appears in `error.details.error_code`. This check makes retries workable: a request that ended in a timeout or a 5xx can be sent again, and it returns 409 if the Bundle Domain was stored.